To read an environment variable inside Anthropic's TypeScript SDK, code calls `readEnv` instead of touching `process.env`. Anywhere other than a Node-only module, `Buffer` and `require` are avoided in favor of `src/internal/utils/base64.ts` and `uuid4()`. A module-scope reference to `process` needs a `typeof process` or `globalThis.process?.` guard. Concealing an import from a bundler is not allowed, whether through `eval`, a variable specifier, or a `webpackIgnore` comment. These runtime and bundling rules come from `CLAUDE.md` in the anthropic-sdk-typescript repository.